An endpoint log with no entry for an automated pull request evaluation isn't a fault. Claude Approvals (beta) assesses GitHub pull requests, custom classifiers defined in the repository included, without sending the pull request content, the classifier prompts or the tool calls to a Claude Enterprise organization's AI security server. Model calls by Claude Security scans (beta), Code Review (research preview) and smart reports are likewise withheld. The organization can view their results, though not their transcripts, because Inference hooks don't count them as governed requests.